A support engineer at a brokerage has seen web reports where one faulty graph left every other graph blank, and she asks how to keep a single failure contained. Reports from the earnings-preview-single skill in the S&P Global plugin, in Anthropic's financial-services repository, follow a fixed pattern for this. Each call to a chart helper, one of the pre-built Chart.js functions from `report-template.md`, must sit in its own `<script>` tag and be wrapped in a try-catch block. A bug in one chart then does not prevent the other charts from rendering. In the skill's example, each catch block logs the figure number with `console.error`:

```html
<script>
try {
  createRevEpsChart('chart-rev-eps', [...], [...], [...], 'Revenue ($B)');
} catch(e) { console.error('Figure 1 error:', e); }
</script>
<script>
try {
  createMarginChart('chart-margins', [...], [...], [...]);
} catch(e) { console.error('Figure 2 error:', e); }
</script>
```